Diego teaches a weekend workshop on testing prompts for Claude, and a student asks how many points to deduct when generated JSON is missing one bracket. The student has sketched a sliding scale with partial credit and a single function meant to handle Python, JSON, and regular expressions together.

Code-based grading, the programmatic check of output format and syntax in a prompt evaluation, is simpler on both counts. It uses a separate validation function for each format type, so JSON, Python, and regex each get their own. Scoring is all or nothing: output that parses successfully receives a perfect score of 10, and output that fails parsing with an error receives 0. Diego tells the student that JSON with a missing bracket fails to parse and so scores 0, while JSON that parses scores 10.